**Claude C# examples seem to be missing `using` lines**

*I pasted an Anthropic C# SDK example into a project that already existed, and it looks like some `System` namespaces were never imported. Are the examples incomplete?*

They rely on a project setting. The example code assumes `ImplicitUsings`, the option that makes common namespaces available without a `using` line in each file. `dotnet new console` turns it on, so freshly created console projects already have it. Open your `.csproj` and look for this line:

```xml
<ImplicitUsings>enable</ImplicitUsings>
```

If that line is absent, add whichever of these the code needs at the top of the file:

```csharp
using System.Linq;
using System.Collections.Generic;
using System.Threading.Tasks;
using System.IO;
```

You still write the SDK's own imports yourself, for example `using Anthropic;` and `using Anthropic.Models.Messages;`.